A wedding videographer likes the idea of asking an assistant for a rough cut, but she worries about receiving a sealed result whose last few seconds she cannot adjust. With the Descript plugin for Claude, the work stays editable. She describes to Claude what she wants, and Underlord, Descript's AI editor, makes each edit. Those edits are made in a Descript project, which she can open and finish by hand. The division of labor has three parts: she directs from Claude, Underlord carries out the edits, and the Descript project remains available for her own final adjustments, such as revisiting a cut that she would have timed differently.